**We tried a hotspot and turned off the ad blocker for our Zoom Meeting SDK web page. I figured the next move is the browser's Network tab. Is that what's recommended?**

Yes. In the Zoom plugin for Claude's Meeting SDK web reference on join timeouts and browser restrictions, the hotspot test and disabling ad blockers or privacy extensions are steps one and two. Step three is to open the DevTools Network tab and verify that both the page and the SDK assets load without 4xx or 5xx errors. Step four is conditional: if you are in an enterprise environment, ask for the organization's allowlist policy for Zoom web traffic. The reference lists organization policy blocking WebSocket, media or Zoom domains among the common root causes.